# Design note: what is exposed in a Claude Code self-hosted environment on Bedrock or Agent Platform

This note covers a Claude Code self-hosted environment (public beta on Team and Enterprise plans) whose runners execute cloud sessions and send model requests to Amazon Bedrock or Google Cloud's Agent Platform, formerly Vertex AI. An orchestrator starts the runners on demand. Three exposures need a decision.

## The orchestrator's health port

`/healthz` and `/metrics` require no credentials, and out of the box the orchestrator offers them on all network interfaces. There are two ways to narrow this:

- Start the orchestrator with `--health-host 127.0.0.1`. Only processes sharing its loopback interface, such as another container in its pod, can then read the endpoints. Every client connecting over the network breaks, so each one must be checked beforehand.
- Leave the flag unset and limit the port with your own network controls. This is the choice when Prometheus scrapes from another pod or host.

## The model credential

Hardening keeps host credentials out of sessions, but it cannot keep this one out. Claude Code runs inside the session, so the credential for model calls must be readable there. Shell commands that Claude runs, Claude Code hooks and stdio MCP servers run as the same user and inherit the session's environment, which lets them read credential variables and files. Whoever gets code running in a session, prompt injection included, can spend on your account while the credential remains valid. The control is scope: the identity holds the narrow model policy or role and nothing more.

## Settings committed to repositories

Runners configured for either provider should start with `--confine-repo-settings enforce`. In that mode the runner refuses sessions on repositories whose committed settings it flags. Rollout therefore begins in `warn`, the default mode, and moves to `enforce` after the logged findings are cleared.